**Reading organization rate limits with AWS credentials**

AWS credentials (access key ID, secret access key and session token), a region and a workspace ID are the inputs of the command below, which retrieves an organization's Messages API rate limits. curl signs the call with SigV4 for the `aws-external-anthropic` service. This is the form that `GET /v1/organizations/rate_limits` takes on Claude Platform on AWS.

```bash
curl https://aws-external-anthropic.$AWS_REGION.api.aws/v1/organizations/rate_limits -H 'anthropic-version: 2026-10-21' --aws-sigv4 "aws:amz:$AWS_REGION:aws-external-anthropic" --user "$AWS_ACCESS_KEY_ID:$AWS_SECRET_ACCESS_KEY" -H "x-amz-security-token: $AWS_SESSION_TOKEN" -H "anthropic-workspace-id: $ANTHROPIC_AWS_WORKSPACE_ID"
```